**Q: Which error codes should my handler recognize when Anthropic refuses a request over approval in an EFS workspace?**

In a Claude Platform workspace with Enterprise Frontier Safeguards (EFS) on, Anthropic can reject a request with a 400 error. Read `error.details.error_code`, which holds one of three values:

- `storage_not_approved`
- `human_review_exemption_not_approved`
- `access_transparency_not_approved`

One caution for your handler: the third code doesn't prove that the request went through the EFS workspace. If you offer EFS to your customers, your workspace without EFS can also return `access_transparency_not_approved`, and those requests follow Anthropic's guidance for customers without EFS.